**What happens when an MCP Task finishes**

An MCP Task in Claude Managed Agents returns its result to the agent when it finishes. The task is a background job that an MCP server runs for a long call, for up to 24 hours, and the agent keeps working and replying to messages until then. Anthropic described this behavior when it announced the beta on December 9, 2026.